Rotating a key, revoking it and logging the operations performed with it all belong to the customer's cloud key management service (KMS) when a Claude Platform organization encrypts data with its own key. The customer performs rotation and revocation there, and the KMS is able to record key operations. Anthropic calls this arrangement customer-managed encryption keys (CMEK), and its CMEK docs describe the scope of a revocation.